**Picking a first cell whose result always says where to go**

A good starting point for a Claude cost search gives one clear next move whether the eval passes or fails. The weakest tier at low effort lacks that property: after a miss, raising the tier and raising the effort are both possible, and nothing chooses between them short of paying for each. The highest cost-plausible new-generation tier at low effort has it, since a pass sends the search down a tier and a fail sends it right. The staircase walk enters at that top-left cell.